Claude GitHub App status is an addition for cloud sessions listed in the Claude Code 2.1.282 changelog. It appears under Settings › Connectors › GitHub and shows whether the app is installed and reachable for the user's account. Alongside the status, it gives steps to connect, install or reconnect.